**Q: We're about to request an Enterprise Admin Console organization for Claude Desktop 3P. Can we set up its login separately and verify our company domain a second time there?**

No. Claude organizations with separate sign-in settings can't verify the same domain. When Anthropic creates the Claude Enterprise organization for your deployment, the outcome depends on the person you name as Primary Owner. If no existing organization has verified that person's email domain, the new organization starts with its own sign-in settings. To have organizations share single sign-on and verified domains, name the same Primary Owner for them. You give that name to your Anthropic representative when you ask for the Enterprise Admin Console, so decide on it before you send the request.